Before calling the Zoom REST API, a server needs an access token, and three environment variables are used to request one: `ZOOM_CLIENT_ID`, `ZOOM_CLIENT_SECRET` and `ZOOM_ACCOUNT_ID`. The first two are combined as `ZOOM_CLIENT_ID:ZOOM_CLIENT_SECRET`, encoded in base64 and placed after `Basic` in the `Authorization` header. The third goes in the query string of a POST whose body is `null`:

```javascript
axios.post(
  `https://zoom.us/oauth/token?grant_type=account_credentials&account_id=${process.env.ZOOM_ACCOUNT_ID}`,
  null,
  { headers: { 'Authorization': `Basic ${credentials}` } }
);
```

The token comes back in the `access_token` field of the response data. In the REST API + Webhooks example of the partner-built Zoom plugin for Claude, this exchange is the `getAccessToken()` function.